`values.yaml`, or the Application on Argo CD, must meet three conditions before you replace a setup-created certificate authority (CA) on a Helm install of a Claude Enterprise MCP tunnel: `tunnel.domain` is set, `certificates` holds only `setupTokenSecret` naming the `tunnel-setup` Secret, and `setup.skip` isn't `true`. For Docker Compose, the `setup` service and `.env` must match the reference deployment, except for your own values, any forward proxy lines and any `COMPOSE_PROJECT_NAME` line. Correct whatever differs.